**Same organization, same prompt: is running it in the Console's playground treated like an API call under ZDR?**

They are treated differently. Legacy zero data retention (Legacy ZDR) excludes any usage in the Claude Console, and playground is explicitly part of that exclusion. An organization's Legacy ZDR arrangement therefore doesn't reach a prompt run there.

What Legacy ZDR does apply to is the Claude Messages API and Token Counting API, for features listed as eligible in Anthropic's feature eligibility table. For those calls, Anthropic doesn't store prompts or responses at rest after the response is returned, except where needed to comply with law or combat misuse. If a test prompt should fall under Legacy ZDR, send it through the Messages API using eligible features instead of through the Claude Console.